**A buyer left a note in German on my Etsy order. I gather the Translate Listings for Etsy plugin handles buyer notes as well as listings, and can draft an answer too. Is that right?**

That's right. The `translate-buyer-messages` skill in the Translate Listings for Etsy plugin, from the Claude marketplace, translates an Etsy buyer's message or order note and writes a reply in the buyer's language. For your order, that means a translation of the note and a response in German. The skill is intended for times when a seller receives a message, a question, personalization text or a complaint in another language.